An analyst who wants to keep control over a financial model can add one line to the request: "Show me the flags before I touch anything." It belongs at the end of a Claude Cowork prompt for a post-earnings update. Claude does the fetching of earnings data and the comparison with the model, then presents what it flagged. Deciding which numbers change stays with the analyst, who looks over those flags first.